Retrying is the correct reaction when a Claude Managed Agents (beta) session has just gone idle and the summary the agent wrote is not among its files. Listing can trail the idle state by a few seconds. With the Anthropic Go SDK, a retry is a fresh call to `client.Beta.Files.ListAutoPaging`; the attempt count and pause in this example are the program's own choice.

```go
found := false
for attempt := 0; attempt < 5 && !found; attempt++ {
    files := client.Beta.Files.ListAutoPaging(ctx, anthropic.BetaFileListParams{
        ScopeID: anthropic.String(session.ID),
        Betas:   []anthropic.AnthropicBeta{anthropic.AnthropicBetaManagedAgents2026_04_01},
    })
    for files.Next() {
        if files.Current().Filename == "summary.md" {
            found = true
        }
    }
    if err := files.Err(); err != nil {
        panic(err)
    }
    if !found {
        time.Sleep(2 * time.Second)
    }
}
```